**Quickest first move for an app that sends identical instructions and tools on each request?** *Our system prompt does start with the current time, if that matters.*

Turn on automatic prompt caching. When a Claude API application is billed again for the same system prompt and tool set on every call, automatic caching is the first lever to enable, ahead of any hand-placed breakpoint. It lowers cost without lowering output quality, so it stays on permanently.

The timestamp does matter. Dynamic content that sits above the cache breakpoint undermines the cache, so move the current time into the user turn and keep the system prompt static. When you measure the change, run requests sequentially and count from the second one, because cache writes at 1.25x otherwise dominate and make the win look like a regression.